Access to self-hosted Claude Managed Agents starts with your Anthropic account team, which is the contact for requesting it. Some developers already belong to a Claude Console organization that has access. Their route is different: they sign in to the Claude Console at https://platform.claude.com and switch to the organization that has access. A new request to the account team is the path for developers who aren't in such an organization.